A backend developer at a language school has a list of new teachers who each need a Zoom account, and she wants to know what her very first request should be.

According to the "User and Meeting Creation Chain" guide in the Zoom plugin for Claude (`partner-built/zoom-plugin` in `anthropics/knowledge-work-plugins`), step 1 creates the user with `POST /users`. The full address is `https://api.zoom.us/v2/users`. The request carries an action, which decides how the account is created and activated:

```
POST /users
action: "create" | "autoCreate" | "custCreate" | "ssoCreate"
Returns: user_id, status
```

Both returned values matter for what follows in the guide's flow. The user's ID goes into the path of the later meeting request, `POST /users/{userId}/meetings`, and the flow waits for the user to be activated before making that request.